**Before and after: turning one Claude request into a tool loop**

This refactoring applies to the Python SDK inventory agent from Anthropic's tutorial, which calls `claude-opus-5-6` on the Claude API with adaptive thinking. Its only tool fetches a product or supplier record and takes one required string, `id`:

```python
get_record: ToolParam = {
    "name": "get_record",
    "description": "Get a product or supplier record by ID.",
    "input_schema": {
        "type": "object",
        "properties": {"id": {"type": "string"}},
        "required": ["id"],
    },
}
```

In both versions, `send()` calls `client.messages.create` with this tool and the `messages` list, then returns the response.

**Before.** The function appends the question and calls `send()` once. Claude replies with a `tool_use` block, its request to run the tool, and the program exits with the question unanswered.

**After.**

```python
RECORDS = {"MUG-7": "stock: 140, weekly sales: 45, supplier: SUP-2"}

def ask(question: str) -> None:
    messages.append({"role": "user", "content": question})
    while True:
        response = send()
        messages.append({"role": "assistant", "content": response.content})
        if response.stop_reason != "tool_use":
            break
        results: list[ToolResultBlockParam] = [
            {
                "type": "tool_result",
                "tool_use_id": block.id,
                "content": RECORDS.get(str(block.input["id"]), "Not found"),
            }
            for block in response.content
            if block.type == "tool_use"
        ]
        messages.append({"role": "user", "content": results})
```

Three things changed:

1. **Storing the response.** `response.content` is appended whole as an assistant message, ahead of the results, so that Claude's thinking blocks return unchanged.
2. **Stopping.** The loop continues while `stop_reason` is `"tool_use"` and breaks on any other value.
3. **Answering calls.** Each `tool_use` block gets one `tool_result`, tied to it through `tool_use_id`. The ID to look up comes from `block.input["id"]`, and an ID missing from `RECORDS` yields "Not found". All results go back together in one user message.